Spotify, Base44 and Legora were among the customers that Anthropic said were already recapturing, as Anthropic itself was, the experience of moving straight from an idea to a program that runs. Anthropic said it showed this through sessions such as workshops on tuning thinking budgets and effort levels across its models and on getting past the basics of Claude Code. Those workshops were part of Code w/ Claude London 2026.